A hobbyist programmer turned off telemetry in VS Code long ago and recently installed the Claude Code extension. She wonders whether the extension follows that editor choice or needs a separate switch.

Since Claude Code 2.1.311, it follows the editor. While VS Code's telemetry setting is off, the extension starts Claude Code sessions with `DISABLE_TELEMETRY` set. Those sessions send no usage metrics, send no error reports and fetch no feature flags. The behavior is tied to the editor setting: it holds while VS Code's telemetry is off and covers the sessions the extension starts. She needs no extra step beyond keeping that VS Code setting off and running version 2.1.311 or later.